A front-end developer named Tobias has been told to build a landing page "in those warm fall colors from the Anthropic skills repo," and he needs the exact hex codes, not a description. The colors his client means belong to Golden Hour, one of the themes in the theme-factory skill of the anthropics/skills repository on GitHub.

Golden Hour uses four colors, each with a fixed hex value:

- Mustard Yellow: `#f4a900`
- Terracotta: `#c1666b`
- Warm Beige: `#d4b896`
- Chocolate Brown: `#4a403a`

That is the complete palette, so Tobias has no fifth shade to hunt for. He copies the four values from `skills/theme-factory/themes/golden-hour.md` into his stylesheet exactly as written, which keeps his page faithful to the theme's warm autumnal look.